The Usage and Cost API, Claude Platform's legacy API for usage and cost reports in Claude Console organizations, supports polling once per minute for sustained use. Calling it more often is acceptable for short bursts, for example while downloading paginated data. A dashboard that needs frequent updates should cache the results that the API returns.